Many settings where the International Rescue Committee (IRC) works have no connectivity, so a dashboard that depends on the internet can't be built for them, according to the IRC's Kristy Crabtree. An HTML version would ordinarily have meant involving engineers at a cost the IRC wouldn't have pursued, she told Anthropic. The Burkina Faso pilot produced one with Claude: a light HTML file, sent to a facility manager, that accepts the local Excel file by drag and drop and works offline.